**Debugging diary: starting a session without MCP servers**

*Goal:* create one Claude Managed Agents (beta) session from our research agent, minus its MCP servers. The agent has skills, several tools and an `mcp_toolset` (a `tools` entry that refers to one of the agent's MCP servers). I am using the Python SDK and the `agent_with_overrides` form, which changes an agent's configuration for a single session.

*Attempt 1.* Sent `"mcp_servers": []` and nothing else. Result: 400. Since I left `tools` out, the session inherited the agent's list, and that list still holds an `mcp_toolset` pointing at a server I was removing. The check looks at the session's effective `tools`, meaning the value after inheritance and overrides.

*Attempt 2.* Added `"tools": []` to wipe the toolset. Result: 400 again, for a different reason. The inherited `skills` list is non-empty, skills need the `read` tool, and so `tools` cannot be cleared.

*Attempt 3.* Overrode `tools` with a list that drops only the `mcp_toolset` entries, in the same request that clears the servers:

```python
session = client.beta.sessions.create(
    agent={
        "type": "agent_with_overrides",
        "id": agent.id,
        "tools": tools_without_mcp,  # every tool to keep, no mcp_toolset
        "mcp_servers": [],
    },
    environment_id=environment.id,
)
```

This one passes both checks.

*Notes for next time.* The `tools_without_mcp` list has to be complete, because a supplied value replaces the agent's value wholesale and anything unlisted is missing from the session. An omitted field inherits, while `null` or an empty array requests clearing. Clearing is unconditional for `system` and `skills`, conditional for `tools` and `mcp_servers`, and impossible for `model`.